**We pass Claude a link to a report that gets regenerated now and then. The link never changes, so I assume the conversation history counts as unchanged?**

That assumption is backwards. With preserved thinking on the Claude API, the prefix check tests whether the content before a thinking block is still what it was, and for a file sent by URL the API compares the bytes it fetched. A stable link that starts serving a new version of your report is therefore a change to an earlier message. That can make later thinking invalid and can lead to a 400 error.

When the content behind a URL can change, send the file as a `file_id` or as base64. Do this from the first request in the conversation.